Drivers at a courier company report missing phones through a web form. Its developer wants each report to end the driver's Claude sessions while leaving them in the organization.

The Claude Enterprise Admin API's sign-out endpoint (in beta) does that, once the person is signed out of or disabled in the identity provider. Using a key with `read:members` and `write:members`, the handler looks the member up in Python:

```python
client = anthropic.Anthropic()

users = client.organization.users.list(email="driver@example.com")
```

The email match tolerates variants of the same address, so the handler checks that the result is the right person. It then sends `POST /v1/organizations/users/{user_id}/sign_out` with that `id` and the headers the endpoint requires.

Two responses need handling. On 503, the handler sends the request again until it returns 200. A 400 with `cannot_sign_out_primary_owner` is also possible and needs its own branch.